**Trace data that Office agents send to a custom OpenTelemetry collector**

Office agents, Claude's add-in for Microsoft Office, send trace data for every user turn once a custom OpenTelemetry collector is configured, an option for Claude Enterprise organizations and direct-provider deployments (Amazon Bedrock, Google Vertex AI, or a gateway). Each turn produces a tree of spans, the parent and child records that make up a trace. The tree captures the prompt, model calls, tool executions, file uploads, and context compaction events. File upload spans appear only when users sign in with a Claude account, so direct-provider deployments don't have them.